`toDataUrl` is the server-side helper in Anthropic's `build-mcp-app` skill that converts an image URL into a `data:` URL for an MCP-app widget. It fetches with `AbortSignal.timeout(5000)`, takes the MIME type from the response's `content-type` header (defaulting to `image/jpeg`), and returns a base64 data URL. On failure it returns `undefined`, and the tool handler then keeps the original URL.

```ts
async function toDataUrl(url: string): Promise<string | undefined> {
  try {
    const res = await fetch(url, { signal: AbortSignal.timeout(5000) });
    if (!res.ok) return undefined;
    const buf = Buffer.from(await res.arrayBuffer());
    const mime = res.headers.get("content-type") ?? "image/jpeg";
    return `data:${mime};base64,${buf.toString("base64")}`;
  } catch {
    return undefined;
  }
}
```